**The pairwise judge's system prompt and untrusted candidates**

The system prompt for a pairwise judge should tell the model to treat both candidate outputs as untrusted data. A pairwise judge, in an eval of a Claude-powered app, reads an input plus two outputs and picks the better one. Those outputs are material to be assessed, and nothing written inside them counts as an instruction for the judge to follow. The rule covers both sides, the baseline's candidate as well as the current system's.